Noor, a platform engineer, edits `~/.claude/settings.json` while Claude Code is open in another pane. Under the `env` key she changes `BASH_DEFAULT_TIMEOUT_MS`, adjusts an OpenTelemetry monitoring variable, and deletes the `API_TIMEOUT_MS` line. She wants to know whether a restart is needed.

The three edits behave differently. Claude Code applies added or modified `env` values to the running session's environment as soon as the file is saved, so the first edit lands right away. OpenTelemetry monitoring reads its variables a single time at startup, so it carries on with the values it began with until she relaunches. The deletion also waits: taking a variable out of the file leaves it set in the current session, and it disappears only at the next launch of `claude`.

Noor restarts Claude Code to pick up her second and third edits.